For a new Claude Code configuration, turn on voice dictation with `{"voice": {"enabled": true}}`. Older settings files may use a standalone Boolean for the same purpose, `voiceEnabled`, which the `voice` object replaced in v2.1.92 and which has been deprecated since then. Those files continue to work because the key is still read. If both forms are set, `voice.enabled` decides. Even `voiceEnabled: true` depends on a claude.ai login and an organization policy that allows voice.